For preflight checks and debugging of a Zoom Meeting SDK integration in Unreal Engine, the Zoom plugin for Claude supplies a checklist that it bills as taking 5 minutes. The link sits in the "Operations" part of the plugin's Unreal skill, `zoom-meeting-sdk-unreal`, where it is the only entry. That checklist is the file `RUNBOOK.md`.